During review of a login feature for an event-ticketing site, a colleague spots that the redirect to Claude includes the server's one-time secret string, unhashed, in the address bar. The author thought it had to travel with the request.

Only its hash does. Sign in with Claude, in beta, requires Proof Key for Code Exchange (PKCE) with the `S256` method. The back end generates a random code verifier, computes its `S256` hash, called the code challenge, and places that hash in the authorization URL. The verifier is left out of the URL, stored with the browser session, and sent later when the back end exchanges the code for an ID token. In Python:

```python
import secrets
from authlib.oauth2.rfc7636 import create_s256_code_challenge

code_verifier = secrets.token_urlsafe(64)  # keep out of the URL
pkce_params = {
    "code_challenge": create_s256_code_challenge(code_verifier),
    "code_challenge_method": "S256",
}
```